Coverage of the Usage and Cost Analytics API is uncertain for three cloud platforms: its documentation page does not list Claude traffic on Amazon Bedrock, Vertex AI or Microsoft Foundry. When an application targets one of them, the reports should not be presumed complete. The first step is to ask whether that traffic appears in an organization whose usage reports are accessible. If it does not, the profile is built from the application's logged `usage` objects or from the platform's own billing view.